**What's the "Reasoning" line in a use-case-triage result supposed to tell me?**

It explains in 1-3 sentences why the proposed AI use case received its classification, and its content depends on the outcome. The use-case-triage skill in the ai-governance-legal plugin (anthropics/claude-for-legal) sets a different task for each of the three results. For an approved use case, the reasoning says what makes it safe. Where the result is conditional, it identifies what creates the risk that the conditions are managing. If the use case is not approved, the reasoning states which red line (one of the company's automatic-no rules) or policy position applies.